**Q: Can I tag Managed Agents deployments with team and project labels? Any size limits?**

Yes. The Claude API's beta `POST /v1/deployments` endpoint accepts an optional `metadata` map of arbitrary key-value pairs with string values. One deployment can hold at most 16 pairs, each key can be up to 64 characters, and each value up to 512 characters. For a longer explanation of what the deployment does, use the separate optional `description` field, which allows up to 2048 characters.

```json
"description": "Triages new bug reports for the mobile team.",
"metadata": {"team": "mobile", "project": "triage", "priority": "2"}
```

Because the values are strings, a number such as the priority above goes in quotes.